**How to make Claude Code's terminal calmer and easier to read**

Three keys cover line width, motion, and input predictions. Each can go in any settings file: user (`~/.claude/settings.json`), project, local, or managed.

```json
{
  "maxProseWidth": 80,
  "prefersReducedMotion": true,
  "promptSuggestionEnabled": false
}
```

1. **Narrow the prose.** `maxProseWidth` keeps lines in Claude's responses readable in a wide terminal and requires Claude Code v2.1.282 or later. With `80`, paragraphs, headings, lists, and blockquotes wrap inside 80 columns, while code blocks and tables keep the terminal's full width. Give it a whole number no lower than `40`, because anything else is ignored. The key is unset by default, and prose then wraps at the terminal edge.

2. **Cut the animation.** Setting `prefersReducedMotion` to `true` reduces or turns off interface animations such as the spinner, shimmer, and flash effects. The default, `false`, leaves them on. The same option appears in `/config` as **Reduce motion**.

3. **Hide the predictions.** Prompt suggestions are the grayed-out predictions in the prompt input. `promptSuggestionEnabled` defaults to `true`, and `false` hides them, as does turning off **Prompt suggestions** in `/config`. For a single session, the environment variable `CLAUDE_CODE_ENABLE_PROMPT_SUGGESTION` takes precedence over the key.

Step 3 matters only where the key applies. Prompt suggestions need a claude.ai or Console account with telemetry on. On Amazon Bedrock, Google Cloud's Agent Platform, and Microsoft Foundry, or when telemetry is off (for example through `DISABLE_TELEMETRY`), `promptSuggestionEnabled` has no effect, and `CLAUDE_CODE_ENABLE_PROMPT_SUGGESTION=1` is the only way to turn suggestions on.